**My custom tool ran twice after I turned on async tools in Managed Agents. Why?**

*My code executes every ID in `stop_reason.event_ids` on each idle event.*

Several `session.status_idle` events can list the same call in a Claude Managed Agents session (beta) with async tools, so that loop repeats work. Track the calls you've run and run each one only once.

Your trigger needs to change as well. With async tools, the agent can continue while a tool call waits for your answer, which means the idle event with the `requires_action` stop reason can come much later or never. Answer each call when its own event, such as `agent.custom_tool_use`, arrives: send `user.tool_confirmation` if `evaluated_permission` is `ask`, and send `user.custom_tool_result` once an allowed custom tool has run.